Your proxy or TLS value in a settings file may go unused in a Claude Desktop session. Claude Code can ignore it, whichever settings file holds it, when Desktop's launch environment for the session already defines the same variable. A proxy variable deployed by your organization takes precedence over the fix described here. Otherwise, to make a local session use your own proxy or certificate value, add the variable to a saved local environment.